Nkechi builds a tutoring app on the Claude API and is drafting a cost estimate. She needs to know how a request is charged when it is refused partway through an answer, and what happens when it is refused before any text comes back.

The `claude-api` skill was updated on these points in Claude Code 2.1.282. According to the updated skill, mid-stream refusals, the ones that come after output has begun, bill at normal rates. Pre-output refusals, which come before any output, count against rate limits. For the billing of pre-output refusals, the skill now links to the "How refusals are billed" docs.

In her estimate, Nkechi prices mid-stream refusals at normal rates, counts pre-output refusals toward her rate limits, and follows the skill's link to "How refusals are billed" for how those are charged.